Server-side compaction results in threshold compaction are handled statelessly: the Claude Messages API returns them in its response, and they make their round trip by way of that response. A compaction result is the summary of older context produced when a conversation reaches its token threshold. This stateless handling is the detail attached to the beta feature's zero data retention status, which is eligible, with restrictions for Covered Models.